**Before launch, finance wants an input-token forecast for our tool-using Claude assistant. Must I run live traffic and read the bills afterward?**

There is a more direct route: token counting. It estimates how many input tokens a Claude API request will use, and the estimate includes the request's tools.

Token counting is also useful when your model has no published size for the tool use system prompt, the special prompt that the API adds whenever tools are provided. Counts are listed for many Claude Opus, Sonnet and Haiku models, but not for Claude Fable 5.1 or Claude Mythos 5.2, for example, and counting works for unlisted models as well. Once you have the estimate, multiply it by your model's input token price. Output tokens and any server-side tool charges need their own lines in the forecast.